# How to make your first user management call for a Claude Enterprise organization

The Admin API lets you manage the people in a Claude Enterprise (claude.ai) organization from code. To start with the Python SDK or the `ant` CLI, set the `ANTHROPIC_API_KEY` environment variable to your Admin API key. Every request must carry the `anthropic-version` header, and both the SDK and the CLI send that header and the key for you.

This Python program lists members, newest first:

```python
client = anthropic.Anthropic()

users = client.organization.users.list(limit=20)

for user in users:
    print(f"{user.id}: {user.email} ({user.role})")
```

The loop does not stop after 20 people. As you iterate, the SDK fetches further pages, so `limit=20` sets the size of each page and the loop visits every member.

A raw response page looks like this:

```json
{
  "data": [
    {
      "type": "user",
      "id": "user_01AbCdEfGhIjKlMnOpQrSt",
      "email": "jane@example.com",
      "name": "Jane Smith",
      "role": "user",
      "added_at": "2026-06-12T09:14:03Z"
    }
  ],
  "has_more": false,
  "first_id": "user_01AbCdEfGhIjKlMnOpQrSt",
  "last_id": "user_01AbCdEfGhIjKlMnOpQrSt"
}
```

Each member holds exactly one organization role, so `role` is a single value out of five: `user` for a standard member, `managed` for someone whose permissions come from the custom roles attached to their groups, `owner` for an organization owner, `membership_admin` for someone who can manage members, and `primary_owner`, which exactly one person in the organization holds.